**Any API server flags to turn on before federating Kubernetes pods with the Claude API?**

One: `--service-account-issuer` must be configured on kube-apiserver. It's a prerequisite for Claude API Workload Identity Federation on Kubernetes, where the cluster's API server acts as the OIDC issuer of the pods' projected service account tokens.

Chances are you won't have to change anything, since most distributions set the flag by default. On kubeadm clusters the value is typically `https://kubernetes.default.svc.cluster.local`. That is a typical value rather than a guaranteed one, so check what your cluster actually uses. Developers who can't view the API server configuration directly can ask their platform team to confirm it.